**After the Compose trial works: going to production**

Getting a first agent session running with `docker compose up` does not make a self-hosted Claude Managed Agents setup production-ready, since the Docker Compose stack is for development only. Production calls for a different deployment path. Anthropic's recommendation is to deploy on Kubernetes with the release's Helm charts, of which there are two.